**Shape of an `image` block that uses `file_id`**

`"type": "image"` marks the Claude Messages API content block for image analysis and visual tasks. When the picture is stored with the Files API, the block holds a `source` object with two entries: `type` set to `"file"`, and `file_id` set to the ID returned at upload. JPEG, PNG, GIF and WebP files are referenced this way, and images are supported on all current Claude models.

```json
{
  "type": "image",
  "source": {
    "type": "file",
    "file_id": "file_011CPMxVD3fHLUhvTqtsQA5w"
  }
}
```